A fund administrator knows her token only by its ticker symbol. She wants TRES Finance to rerun the gain and loss figures for that one holding, but the rerun asks for a number she doesn't have.

The number is an asset class ID. The `triggerCostBasis` mutation targets specific assets through `assetClassIds`, an array of integers. To find those IDs, the tres-cost-basis skill in the TRES Finance plugin for Claude Code queries `assetBalance` or `assetClass` first. An `assetClass` lookup looks like this:

```graphql
query AssetClasses($limit: Int) {
  assetClass(limit: $limit) {
    results { id symbol name }
  }
}
```

Each result pairs an `id` with a `symbol` and a `name`, so her ticker can be matched to its ID. That ID then goes into `assetClassIds`, which limits the cost basis recalculation to her asset.